**Best practices in the Claude Code Action solutions guide**

The solutions guide for Claude Code Action (`docs/solutions.md` in `anthropics/claude-code-action`) ends with five best practices that apply to all of its automation examples. They are to be specific in prompts, include the expected output format, set clear success criteria, provide context about the repository, and use inline comments for code-specific feedback. Claude Code Action is the GitHub action that runs Claude Code on pull requests and issues.